**Q: Some of our people set up their Claude Desktop configuration on their own machines instead of getting it from IT. Anything to watch for if I now add Claude Code managed settings to those devices?**

Yes, watch file downloads. If users applied their Claude Desktop configuration locally, putting new Claude Code managed settings (the administrator policy for Claude Code) on the device can limit file downloads from SSH and Windows Subsystem for Linux (WSL) sessions. This is one of the side effects to check before you deploy new managed settings for Claude Desktop on third-party (3P). Deploy to a test machine first and start a new Code session there.